Devon builds a chat widget that shows Claude API output as it streams. His handler sorts failures by exception class, which works for ordinary requests, but a failure partway through a stream never matches any of his specific branches.

The timing explains it. An `error` event in a stream arrives after a 200 response, so in the Claude SDKs it never gets the error class for a status or for an error code. The CLAUDE.md file of `anthropic-sdk-typescript` lists this among the rules the Claude SDKs share, and says of the TypeScript SDK that an error event in a stream throws a plain `APIError` with no status.

The way to tell these failures apart is the `error.type` in the event. Devon keeps his class-based branches for errors that come as API responses and adds a check on `error.type` for those that arrive mid-stream.